Opus, Sonnet, and Haiku models are all supported by Claude Managed Agents (beta). Seven Opus IDs, four Sonnet IDs, and two Haiku IDs are on the list. Two of them, `claude-opus-4-5-20251101` and `claude-haiku-4-5-20251001`, carry a date suffix. Managed Agents supports Fable and Mythos models too.

```text
claude-opus-5-6    claude-opus-5-5    claude-opus-5
claude-opus-4-8    claude-opus-4-7    claude-opus-4-6
claude-opus-4-5-20251101
claude-sonnet-5-6  claude-sonnet-5-5  claude-sonnet-5
claude-sonnet-4-6
claude-haiku-5-5   claude-haiku-4-5-20251001
```